# Troubleshooting self-hosted sandboxes in Claude Managed Agents

These entries apply to environments created with `config.type: "self_hosted"`, where a worker on your infrastructure executes the agent's tools.

**I called `handle_item()` expecting it to wait for new work.** That method of the SDK's `EnvironmentWorker` (also spelled `.handleItem()` and `.HandleItem()`) never polls. It handles one work item that was claimed beforehand. For a process that keeps fetching work until cancelled, use `.run()`.

**A non-session work item was stopped and my code did not stop it.** `handle_item()` does this itself: it ignores work items that are not sessions and force-stops them.

**I cannot tell which values an argument-free `handle_item()` call is using.** Inside an `ant beta:worker poll --on-work` container it needs no arguments. IDs come from `ANTHROPIC_WORK_ID`, `ANTHROPIC_ENVIRONMENT_ID` and `ANTHROPIC_SESSION_ID`, and the per-session secret comes from `ANTHROPIC_WORK_SECRET`. For the key, check the worker's `environment_key` first, since `ANTHROPIC_ENVIRONMENT_KEY` is second in line.

**My network team asks which inbound port Anthropic needs.** Anthropic makes no connection into your network. Traffic is outbound-only, with your worker long-polling the work queue.

**The agent's web fetches do not show up in my sandbox's egress.** `web_fetch` and `web_search` run on Anthropic's servers, for self-hosted environments as well as cloud ones. To limit them, use `allowed_domains` or `blocked_domains` in the agent toolset, or turn the tools off there.

**I want to know where the skills in my sandbox came from.** Anthropic stores the agent's skills, along with attached memory store contents, and copies both in for the session. Memory changes are synced back to Anthropic.